Joining with local video on, audio connected and audio unmuted is the starting state chosen in the session-join example of the Zoom plugin's video-sdk/linux skill, which covers the Zoom Video SDK for Linux. These choices are made on the `ZoomVideoSDKSessionContext` through `videoOption.localVideoOn = true`, `audioOption.connect = true` and `audioOption.mute = false`. A fourth flag is also switched to `true`, and its name carries a transposed spelling, "Mutli", in the skill's code: `autoLoadMutliStream`.

```cpp
ZoomVideoSDKSessionContext session_context;
session_context.videoOption.localVideoOn = true;
session_context.audioOption.connect = true;
session_context.audioOption.mute = false;
session_context.autoLoadMutliStream = true;
```